Firmware Update Rules is a Zoom Phone endpoint group in the granular OAuth scopes reference of the Zoom plugin (anthropics/knowledge-work-plugins). Five of its scopes act on rules, and each has an `:admin` and a `:master` form. `phone:read:list_firmware_update_rules` lists rules, and `phone:read:firmware_update_rule` gets rule information. `phone:write:firmware_update_rule` adds a rule, `phone:update:firmware_update_rule` updates one, and `phone:delete:firmware_update_rule` deletes one.